**Add** is the menu on the **Plugins & skills** page in the **Organization settings** of a Claude Team or Enterprise organization for bringing in plugins and skills. **Upload a skill** and **Create a skill** each add one skill for the organization. **Upload a plugin** takes a plugin zip, and **Create a plugin** lets you write one in the browser. **Sync from GitHub** and **Sync from GitLab** connect a plugin marketplace repository that contains your plugins. **Add marketplace** brings in another source of plugins, such as one of Anthropic's catalogs.